Two copies of a sentence about allergen labeling ended up in the notes that a bakery-ordering agent keeps between sessions, and the developer wants one gone. Her worry is timing: the agent might add something useful to that file between her review and her removal.

Those notes live in a Claude Managed Agents memory store (public beta), a collection of small text files called memories. Deletion from application code goes by the memory's `mem_...` ID rather than its path. In the Python SDK:

```python
client.beta.memory_stores.memories.delete(mem.id, memory_store_id=store.id)
```

Adding `expected_content_sha256` makes the delete conditional on the memory's content hash, so she supplies the hash of the text she reviewed:

```python
mem = client.beta.memory_stores.memories.retrieve(memory_id, memory_store_id=store.id)
client.beta.memory_stores.memories.delete(
    mem.id,
    memory_store_id=store.id,
    expected_content_sha256=mem.content_sha256,
)
```

The SDK sets the `agent-memory-2026-07-22` beta header on these calls automatically.